**Q: I'm loading the Zoom Video SDK for Web with a script tag instead of npm. I can still just use `ZoomVideo` like in the npm examples, right?**

Not directly. When the Zoom Video SDK for Web comes from the CDN script, it exports as `WebVideoSDK`, not `ZoomVideo`. The `video-sdk/web` skill in the Zoom plugin for Claude shows the line you need, which takes the `default` property of `WebVideoSDK` and assigns it to the familiar name:

```javascript
// CDN exports as WebVideoSDK, NOT ZoomVideo
const ZoomVideo = WebVideoSDK.default;
```

That assignment takes the place of the npm statement `import ZoomVideo from '@zoom/videosdk';`, and afterward your code has a `ZoomVideo` variable to call.